**Organization-scoped personal and service account keys in Terraform**

A personal key or service account key scoped to the organization, rather than to one workspace, has limits in the Anthropic Terraform provider on the Claude API. It can't manage service accounts, workspace service accounts or federation resources. It manages workspaces only if its user or service account has the admin organization role. It can't manage Claude Managed Agents resources unless the provider block sets `workspace_id`:

```hcl
provider "anthropic" {
  organization_id = "00000000-0000-0000-0000-000000000000"
  workspace_id    = "wrkspc_00000000000000000000000"
}
```